You may want Claude, in a Slack group DM with colleagues, to use a connector from your own claude.ai account. Claude Tag can do that for a task you request, and it needs your permission first. Requests from anyone else in the conversation never use your connectors. One condition sits above all of this: your organization must have personal connectors in channels turned on.